**Q: Can I check that my Python MCP client works without launching my whole application?**

Yes, you can run the client directly. In the Claude Academy course "Building with the Claude API", the file with the custom Model Context Protocol (MCP) client class, `MCPClient`, has a simple testing harness at the bottom. It uses the class as an async context manager, calls one of its methods and prints the result:

```python
async with MCPClient(
    command="uv", args=["run", "mcp_server.py"]
) as client:
    result = await client.list_tools()
    print(result)
```

Here `list_tools()` is the client method that gets all available tools from the MCP server. A successful run prints the server's tool definitions, which in the course project include `read_doc_contents` and `edit_document`.